The lesson reflection at the end of the first lesson of "AI Fluency for small businesses", a Claude Academy course, puts three questions to small business owners. It asks whether the AI conversation surfaced anything new about their business, which parts of their operations stand to benefit most from AI collaboration, and what values or standards should guide how they use AI in the business.